**Lowering `effort` and changing model tier**

`effort` is the first setting to lower when thinking and tool calls dominate Claude API cost and the eval has headroom. Next comes a check for a newer model in the same tier. Only after that does dropping a model tier come into play, followed by a fresh sweep of `effort` values on the new model. These reductions are always a direct capability trade, so they proceed one notch at a time against the eval.